**Choosing a model for a network defense assistant**

A security vendor is building an assistant that helps analysts triage suspicious activity on corporate networks. The lead developer has heard of two Anthropic models, one called Fable and one called Mythos, and plans to budget a week for comparing their limits and prices.

The comparison is unnecessary for the version 5 pair. Claude Mythos 5 is the same model as Claude Fable 5, with identical specifications and identical pricing. What sets Claude Mythos 5 apart is how it is offered: it is provided for defensive cybersecurity work, to organizations verified through Anthropic's verification programs. Anthropic describes it as the most capable model for cybersecurity and biology research.

Estimates of context size or token prices made for Claude Fable 5 therefore carry over to Claude Mythos 5 ($10 per million input tokens, $50 per million output tokens). The step that remains for the vendor is verification.